In a website builder, Claude writes whole pages by passing HTML as the input to a save-page tool. The preview pane sits empty for a long stretch and then fills, and the developer wants users to watch the page take shape.

Fine-grained tool streaming, part of message streaming in the Messages API, sends a tool's input to the client as Claude writes it. The server does not first buffer and check the JSON, so the preview can update as the input arrives.

One condition matters if the save-page tool uses strict tool use, which makes inputs follow the tool's JSON Schema. On models later than Claude 5.5, a strict tool's input can arrive in larger parts or all at once. The preview code should cope with small fragments, big chunks and a single delivery.